**Add key on Claude Enterprise for Azure Key Vault**

**Add key** on Claude Enterprise lives under **Encryption keys** on the **Data and privacy** page (`https://claude.ai/admin-settings/data-privacy-controls`), part of **Organization settings** in claude.ai. It starts registration of an Azure Key Vault customer-managed encryption key (CMEK). In its dialog, you tick the checkbox confirming you've read the CMEK documentation before clicking **Continue**. The addition is permanent, and it turns off or changes some features for all users. Use a separate organization to try CMEK first.